**Q: We have five small functions for Claude to call, and the plumbing code is getting longer than the functions. Does the SDK have anything that takes it over?**

Yes, the tool runner. Done by hand, a client tool call (one that your application executes) means finding the `tool_use` block in Claude's response, running the matching function, and sending another request with a `tool_result` block. With the tool runner, the SDK runs your tools and sends the results back to Claude automatically, so you skip writing that round trip. Your five functions remain yours to write. What goes away is the code that passes calls and results between them and the Claude API.